**Q: I made a custom role in Claude Enterprise that turns off web search, assigned it to a group, and everyone in the group can still search. I thought group membership was all it took?**

Group membership alone isn't enough. Custom roles in Claude Enterprise only affect members whose role is set to "Custom." Anyone holding the User, Admin, or Owner role gets permissions directly from that role, and the custom roles attached to their groups play no part.

Check the role on each person in the group first. If they show as User, for example, change them to "Custom" so that their access comes from the custom roles assigned to their groups. Also look at their other custom roles, since a feature that is enabled for the organization is granted if any one of a member's custom roles grants it.